# Reference: reading the GitHub table on the Git providers page

Claude organization admins use **Organization settings > Git providers** to link GitHub for Claude Tag. After you click **Connect** beside the **GitHub** heading and finish the GitHub authorization, a table shows the GitHub accounts where the Claude GitHub App is installed. With an account connected, the heading's button changes from **Connect** to **Add organization**.

## Columns

- **Type** is either **Organization** or **Personal**.
- **Status** shows **Connected** for an account linked to your Claude organization and **Not linked** for one still waiting to be linked.

## What you see and what to do

| On the page | Meaning | Action |
|---|---|---|
| Row with **Not linked** | The app is installed but the account isn't linked | Click **Link** in that row |
| No row for your organization | The app may not be installed there | Click **Add organization** and install on github.com; the row then shows **Connected** |
| Note under the table counting hidden organizations | GitHub single sign-on (SSO) is hiding them | Authorize the Claude app for those organizations on GitHub |
| **Authorize SSO** instead of **Link** | Your GitHub token lacks authorization for that organization's SSO | Click it, authorize on github.com, return, then link |
| **Enable GitHub integration** under the table | The GitHub connector is off for your Claude organization, so no accounts to link appear | Click the button to turn the connector on |

An absent organization has more than one possible cause, so check below the table for the SSO note or the **Enable GitHub integration** button before starting a new install.